**The irreversible step to weigh before attaching an end customer to a workspace**

Permanently giving up a workspace is the cost of removing the end-customer record tied to it on Claude Platform. Consider a customer who leaves your service after you attached their record to a workspace through `user_profile_id`. Deleting the record isn't possible while that workspace remains unarchived, and there is no way to undo an archive. The required order is to archive the workspace and then delete the user profile.